**Q: Should I re-send my pause? The session rows in the console all say Idle, and I expected them to say Paused.**

**Idle** rows alone are no sign that the pause failed. The console on a self-hosted Claude Managed Agents server can display an agent's sessions as **Idle** while the agent itself carries the label **Pausing…** or **Paused**, so the session labels may not show the pause at all.

Judge progress by the agent. Retrieve it and read `status.type`, which usually reaches `paused` within 30 seconds. With the Python SDK:

```python
client = Anthropic()

agent = client.beta.agents.retrieve("agent_local_011CYm1BLqPXpQRk5khsSXrs")
print(agent.to_dict().get("status"))
```

Replace the ID with your own agent's.